Raw Streaming in the Zoom Windows Meeting SDK, the method that captures raw meeting data under live streaming permission, works only when three conditions are all met. The current user must have raw live streaming permission. The meeting host's account must be Pro, Business, Education or Enterprise. The host must also be licensed for live streaming. These requirements appear in the Zoom plugin's raw video capture guide.